**What date ranges does `/v1/organizations/analytics/usage` accept? I want three days at minute resolution around an incident.**

You'll need three requests. With `1m` buckets, a single call to Anthropic's Usage and Cost Analytics API (beta) spans no more than 24 hours, so fetch each day separately. Without minute buckets, the cap is 31 days per request, and anything longer also has to be split.

The start of the range has its own rules. `starting_at` is required on every request. It has to fall on or after 2026-01-01, and it has to be within the last 456 days. Both conditions must hold, so check the incident date against each of them. The same limits apply to `/v1/organizations/analytics/cost`.